**Checking tunnels from the command line**

With an API key stored in the environment variable `ANTHROPIC_API_KEY`, one shell command shows tunnels from the Claude API:

```bash
curl https://api.anthropic.com/v1/tunnels -H 'anthropic-version: 2026-10-21' -H 'anthropic-beta: mcp-tunnels-2026-06-22' -H "Authorization: Bearer $ANTHROPIC_API_KEY"
```

The key travels after the word `Bearer` in the `Authorization` header, and `anthropic-beta: mcp-tunnels-2026-06-22` is mandatory. The endpoint being called is List Tunnels, part of the research-preview Tunnels API, which can change with no deprecation period.